**Promised, observed, unstated: sorting the rules for workflow phases**

A workflow run in Claude Managed Agents (beta, dynamic workflows) may declare *phases*, named stages listed in `phases` on `workflow_run.created`. The events `workflow_run.phase_started` and `workflow_run.phase_ended` mark them. What a developer sees of phases falls into three groups of unequal reliability.

**Promised**

- Each phase that starts also ends.
- A phase still open at the run's end receives its `workflow_run.phase_ended` ahead of `workflow_run.status_ended`.
- One caveat applies: once the session is archived, neither event arrives on the stream. Listing the session's events retrieves them.

**True today, without a promise**

- `phases` names all of the run's phases.
- Phases execute one at a time, following the list's order.
- No phase runs more than once.

Code should survive all three changing. Match an end to its start with `phase_started_id` and ignore position. Distinguish phases by `id`, since two may share a `name`. Tolerate an empty list, several phases open together, and a started phase that was never listed. Listed phases that never start must also be accepted. They produce no events and can occur in a run that completes.

**Never stated by phase events**

A phase event says which phase is open and is silent on whether its work finished. A run cut short in the middle of a phase still closes that phase. How the run ended comes from `result.type` on `workflow_run.status_ended`: `completed` if the workflow finished (no evidence the work passed), `stopped` if the agent stopped it or the session was archived (unspecified which), and `error` if it couldn't finish. Switch on that field first and include a default case, because further values may be introduced for runs that end some other way.